**Does asking for input while working count as double-checking?**

A developer building a support agent on Claude Managed Agents (beta) has left out auditor agents and second model calls from the client, because those extra passes multiply the cost of each answer. One option remains open: the agent may consult something mid-turn, before it replies. That is decided separately and isn't classed with the passes that grade or redo a finished answer. The thing consulted in this way is called an advisor.